**Claude Duet found the item I wanted, but the payment wouldn't go through on that site. I thought Shop Pay in Claude Duet worked everywhere?**

It doesn't work on every site. One current limitation is that some sites can block Claude Duet from paying with Shop Pay, Shopify's wallet. If that's what happened here, you may need to finish the purchase yourself.

Shop Pay is available only in Claude Duet, which is a research preview for Pro and Max plans in the US. If you think the trouble is with Claude Duet itself, tell Claude Duet what happened in the chat, and it passes your report to Anthropic's team.